**Making the market sizing spreadsheet from Claude Cowork adjustable**

*Cowork gave me an Excel workbook with my market size calculations. My boss will ask "what if growth is slower?" Is there a way to play with the inputs?*

What you want is a sensitivity model, an interactive Excel model in which you adjust key assumptions and see how the market size changes. Claude can turn the existing workbook into one when you continue the Cowork conversation with a follow-up prompt such as:

```
Turn the Excel into a sensitivity model. Let me adjust the growth rate, market penetration, and competitive capture assumptions to see different scenarios.
```

Name the assumptions you want to control, as this prompt does with growth rate, market penetration and competitive capture. Lowering the growth rate then shows the slower-growth scenario.